Users of Rafael's project-management assistant connect and remove integrations from a sidebar in the middle of a conversation. He needs the agent's tool connections to follow the sidebar, and he needs to show the user what actually changed.

`setMcpServers(servers)`, a method of the `Query` object in the TypeScript Agent SDK, fits this. It takes a record that maps server names to `McpServerConfig` values and replaces the MCP servers that the method manages.

```typescript
// calendarConfig is an McpServerConfig
const result = await q.setMcpServers({ calendar: calendarConfig });
console.log(result);
```

The managed set is specific: servers added through `setMcpServers()` and in-process SDK servers. Because the call replaces that set, Rafael's in-process SDK servers fall within its reach too. The promise resolves with an `McpSetServersResult` that names which servers were added and removed, along with any errors, which gives the sidebar its status text.